**Q: I'd like one function that every Zoom API response passes through, so failures get logged usefully. Is there a pattern for that?**

The common-errors reference in the partner-built Zoom plugin for Claude offers `handleApiResponse(response)`. When `response.ok` is false, it parses the JSON error body and logs the HTTP status. If `error.errors` is an array, it logs each `field` and `message`. It then throws an Error formatted as `${error.code}: ${error.message}`. Otherwise it returns the parsed JSON.

```javascript
async function handleApiResponse(response) {
  if (!response.ok) {
    const error = await response.json();
    
    console.error(`API Error ${response.status}:`, error);
    
    // Check for validation errors
    if (error.errors && Array.isArray(error.errors)) {
      error.errors.forEach(err => {
        console.error(`- Field "${err.field}": ${err.message}`);
      });
    }
    
    throw new Error(`${error.code}: ${error.message}`);
  }
  
  return await response.json();
}
```